At a home brewing supply shop, the prompt for the Claude support chatbot holds fixed material (recipes, equipment guides) plus changing material (seasonal kits, each customer's notes). The API bill climbed first, answers then slowed, and one request ran out of room.

All three symptoms can come from one cause. Putting large amounts of static and dynamic context in the prompt can lead to high costs, slower response times and reaching context window limits. Retrieval Augmented Generation (RAG) addresses this by retrieving only information relevant to the current query. In systems with extensive context requirements, RAG for support use cases has been shown to increase accuracy, reduce response times and reduce API costs. Anthropic's RAG recipe gives a worked example: https://platform.claude.com/cookbook/capabilities-retrieval-augmented-generation-guide.